**What goes in a README, going by the documentation skill in Anthropic's Engineering plugin?**

Four things, according to the `documentation` skill in the Engineering plugin from anthropics/knowledge-work-plugins. First comes an explanation of what the project is and why it exists. Next is a quick start, with a specific target attached: less than 5 minutes to first success, written in the skill as "Quick start (< 5 minutes to first success)". Configuration and usage form the third item. The last is a contributing guide. The time target applies to the quick start alone.